`/litigation-legal:matter-briefing [slug]` is a command in Anthropic's litigation-legal plugin that produces a briefing on a specific matter, identified by its slug. It takes no subcommand and is described as useful for in-house portfolio review. It is separate from `/litigation-legal:matter-workspace`, which is where workspace management (`new`, `list`, `switch`, `close`, `none`) lives.